**When a mod can override a blocking hook**

*We're on a Team plan and I've logged in on this laptop, though this Claude Code session runs on an API key. Could a mod approve a call that my `PreToolUse` hook blocked?*

It could, depending on the machine. A mod can approve a call blocked by a `PreToolUse` hook (one that fires before a tool runs) when the machine lacks both managed settings and a `managed-mcp.json` file, and the session doesn't use `/login` credentials for a Team or Enterprise plan. A stored login doesn't count by itself: a session that runs on an API key or a long-lived `CLAUDE_CODE_OAUTH_TOKEN` isn't using that login.

Plan mode narrows this. There, a mod can approve such a blocked call only when it's read-only, which excludes file edits.